**Decision guide: which repository entry form for a Claude Tag Bundle?**

A Bundle in the Claude Tag API (beta, for Claude Enterprise organizations only) has two GitHub repository lists. The write access list is `repositories`, or `Repositories` in C# and Go. The read-only list is `read_only_repositories`, written `readOnlyRepositories` in Java and PHP and `ReadOnlyRepositories` in C# and Go. In every entry form, `owner` means a GitHub organization.

**One repository on github.com.** Use `owner/repo`, for example `acme/api`. This is the only form that both lists accept, so you can grant either write or read-only access with it.

**Everything in a github.com organization.** Use `owner/*`, for example `acme/*`, in the write access list. It names every repository that the GitHub App reaches in that organization, and it extends to repositories the App reaches there later. Choose it when you want coverage to grow, and list repositories by name when you want a fixed set.

**Repositories on a GitHub Enterprise host.** Prefix the host: `host/owner/repo` for one repository or `host/owner/*` for all that the GitHub App reaches in the organization. Both forms go only in the write access list.

**Read-only access to a whole organization.** No wildcard is available, because the read-only list doesn't take `owner/*`. Name each github.com repository individually as `owner/repo`.

**Read-only access on a GitHub Enterprise host.** The read-only list takes neither of the host forms.

One common mistake is to write `github.com/acme/api`. The `host` part is never `github.com`, so the correct entry for that repository is `acme/api`.